**Q: How do I make the Claude Code CLI refuse to start unless it has our latest server-side policy?**

Set the managed setting `forceRemoteSettingsRefresh` to `true`. It is a Boolean that defaults to `false`. When it is on, Claude Code blocks CLI startup until it has freshly fetched your server-managed settings. If that fetch fails, Claude Code exits instead of carrying on with cached settings or none at all.

```json
{
  "forceRemoteSettingsRefresh": true
}
```

Two exceptions apply. A session that doesn't fetch server-managed settings starts without waiting. The `claude auth` subcommands are also exempt, so a user can still re-authenticate when expired credentials are the reason the fetch is failing.